**I added a domain close to ours to the Smart Embed approved list, so the Zoom Phone sign-in hang can't be a domain issue, right?**

It still can be. For Zoom Phone Smart Embed sign-in or calling failures, the phone reference in the Zoom plugin for Claude says the approved Smart Embed domain must match the real runtime origin exactly, so a near match is worth ruling out first. Next, confirm that the `origin` parameter is domain-level where that is required and is not path-mismatched. The reference also says to verify the Zoom client's sign-in state and the account's licensing prerequisites, add strict `postMessage` origin handling, and validate the sequence in which events initialize.